Teams may know that a legacy system has to change and still hold back because they fear what could happen if they try. Anthropic calls this paralysis and says it leads to a status quo that grows increasingly untenable. Behind it is a culture of fear about touching systems labeled "working," a word that often stands for "we're afraid to verify if it actually works correctly." The description comes from Anthropic's Code Modernization Playbook.